**Authorization endpoint must be reachable from browsers**

**Authorization endpoint**, in the Tunnel OAuth configuration of a Claude Enterprise MCP tunnel, holds the sign-in URL, and members' browsers must be able to reach that URL. Setting it accordingly fixes a sign-in that redirects to a tunnel address that doesn't load. The Tunnel OAuth configuration is one method for how Claude finds the endpoints; if you chose another, apply that method to supply a reachable sign-in URL.